**Our competitors rank for loads of topics we've never written about. Can the Automations.app Keyword Research Skills plugin help me work out which ones actually deserve a page?**

That is the job of its content-gap-analysis skill. Automations.app's listing in the Claude marketplace says the skill finds credible gaps by drawing on two inputs: competitor rankings and first-party coverage, meaning what your own site already covers. Its stated use is to separate related topics where you are missing a page from topics that are worth ignoring. So a topic that a competitor ranks for isn't automatically something to write about; the skill is there to help you tell the two kinds apart.